An async Python app may want to print Claude's text as it arrives and still hold the whole message afterward. It can loop over `stream.text_stream`, then await `stream.get_final_message()` and serialize the result with `to_json()`. These come from a context manager in the Anthropic Python SDK that accumulates the response and adds SDK-specific events: `client.messages.stream(...)`.

```python
from anthropic import AsyncAnthropic

client = AsyncAnthropic()


async def main() -> None:
    async with client.messages.stream(
        model="claude-opus-5-6",
        max_tokens=1024,
        messages=[{"role": "user", "content": "Write a haiku."}],
    ) as stream:
        async for text in stream.text_stream:
            print(text, end="", flush=True)
        message = await stream.get_final_message()
        print(message.to_json())
```